**Is archiving an agent in Claude Managed Agents like archiving an email, where I can pull it back out later?**

No, it's one-way. After `client.beta.agents.archive` (Go: `client.Beta.Agents.Archive`), the agent is read-only and new sessions cannot reference it. Sessions that already exist continue. No unarchive operation exists in the Managed Agents beta, so archived is the agent's terminal state.

There's also no `delete` to reach for instead. The agent methods in Python and TypeScript are `create`, `retrieve`, `update`, `list` and `archive`, which makes `archive` the only removal operation. Call it only when you're sure that you'll never need to edit that agent or start another session from it.